**Building a computer use agent, first time. What's the largest image resolution Claude Opus 4.7 takes, and is there a flag to turn it on?**

The maximum is 2,576 pixels on the long edge, and there is nothing to switch on. When Claude Opus 4.7 launched on April 16, 2026, it raised the limit from 1,568 pixels to improve performance on computer use, screenshot understanding, and document analysis. High-resolution support is automatic and needs no beta header. Plan for the token cost, though: on Claude Opus 4.7, images might use up to approximately 3x more image tokens than on prior models, which matters for an agent that sends many screenshots.